**Compile error handing an `Optional<String>` to `baseUrl(...)`**

*Our config loader returns `Optional<String>`, and we fed it straight into `HttpRequest.builder().baseUrl(...)`. After upgrading the Claude API Java SDK, that line fails. Can I unwrap it to null as a quick fix?*

No, that route is closed too. In the Java SDK release for API version `2026-10-21`, the builder's `baseUrl(Optional<String>)` overload is removed, and the remaining `baseUrl(String)` no longer accepts `null`. Resolve the optional to an actual URL before you call the builder, for example with a fallback:

```java
HttpRequest request = HttpRequest.builder()
    .method(HttpMethod.GET)
    .baseUrl(configuredUrl.orElse("https://api.anthropic.com"))
    .build();
```

Skipping the call when the optional is empty doesn't work either, because `build()` throws an `IllegalStateException` without a base URL.